Andre made a small reaction game that runs inside Claude Code. He asks for 60 screen updates a second but sees far fewer, and rapid clicking registers only some of the hits.

The game is a mod, a plugin with event hooks, and it requests redraws like this:

```js
$.ui.invalidate('ui.render');
```

These redraws are throttled to 10 a second. The terminal allows 30 a second for the visible pane, the expanded band, and the hint line under the prompt. Calls that come sooner are coalesced, meaning they are merged. Clicks have a separate limit: `ui.pointer` clicks are limited to two a second, and the app drops the rest.

Andre should pace the animation for 10 or 30 frames a second, depending on where it draws, and design play that needs no more than two clicks a second.